`CreateBatchInference` lets a principal submit a message batch with `POST /v1/messages/batches` on Claude Platform on AWS. Collecting the output afterward depends on a second AWS IAM action, `GetBatchInference`, which authorizes `GET /v1/messages/batches/{id}` for metadata and `GET /v1/messages/batches/{id}/results` for the results. Metadata and download share that one action, so a policy with a `Get*` wildcard in the `aws-external-anthropic` namespace also lets its principal download batch results.